A workflow that changes course according to the user's answers is one sign that a Claude Code slash command should ask questions as it runs. Other signs are collecting preferences for configuration, letting the user choose more than one item, offering complex options that cannot be picked without context, and posing multiple-choice decisions where explanations are needed. Anthropic's plugin-dev command-development skill lists these five situations as the times to use the AskUserQuestion tool.